After turning on idle release, Rafael noticed that his Claude Code runner processes were quitting one by one, and he suspected a crash.

The exits are expected. In a Claude Code self-hosted environment (public beta on Team and Enterprise plans), `--release-idle-session-min` makes a runner release sessions that stay idle for the given number of minutes. When a runner releases its last session, it starts a normal exit. To keep the fixed fleet at full size, Rafael has his process supervisor restart each runner when it exits. The restart should happen on a fresh filesystem, in line with the hardening practice of running each runner process in a new container or VM that's destroyed when the process exits.